Kwame, a help desk lead at an engineering firm with many remote staff, wants two lists from Zoom Phone: users whose personal location is detectable, and each user's permission for sharing location. He is unsure what his app should request for these calls.

The Zoom plugin's granular scopes reference, kept in the anthropics/knowledge-work-plugins repository, lists the OAuth scope (the permission string an app requests) for each endpoint. According to it, the Dashboard endpoint "List detectable personal location users" and the Dashboard endpoint "List users permission for location sharing" use different read scopes:

```
phone:read:detectable_personal_location:admin
phone:read:detectable_personal_location:master
phone:read:location_sharing_permission:admin
phone:read:location_sharing_permission:master
```

Kwame needs `phone:read:detectable_personal_location` for the first list and `phone:read:location_sharing_permission` for the second, each with an `:admin` or `:master` suffix.